The marketing and training teams at a hotel group have asked Simone, who administers the company's Claude Enterprise plan as an Owner, to let them make short animated explainers. She is happy to agree but wants to begin with those two teams before opening it to everyone.

The feature they want is Claude Motion, in beta on Team and Enterprise plans. Owners and Primary Owners switch it on or off for the organization in **Organization settings > Artifacts**, at claude.ai/admin-settings/artifacts. It is off by default on Enterprise, so Simone has to turn it on there. On Team plans it starts on, and owners use the same page to turn it off.

Her limited rollout is possible because she is on Enterprise: owners on that plan can restrict Claude Motion to specific groups with custom roles.